**Q: FastAPI backend, need Pine Labs checkout. Does Pine Labs Payments Assistant write the code, and do I have to tell it my framework?**

FastAPI is supported. Pine Labs Payments Assistant, a plugin in the Claude marketplace, generates Pine Labs checkout integration code for Django, Flask, FastAPI, Express, Next.js or Gin. To work out which stack you use, its integration tools read your project's dependency files and detect it from those. The code they generate is for you to review before applying it. The plugin also pulls the right API reference from the live OpenAPI specs, which helps when you need to check an API while building the integration.